On-call work with @Claude belongs in the Slack channel, because the channel holds the connections and the audit trail. Moving the conversation to a private chat leaves the channel's Claude Tag setup behind and puts the work on the individual's claude.ai seat, under that person's own limits. The On-Call Kit's TAG-SETUP.md gives this warning under the heading phrase "DMs are different."